**Q: I'm new to the Zoom Meeting SDK on Mac. I assumed I'd join the meeting first and hook up my event handlers once I'm in. Is that the right sequence?**

No, the handlers are registered at the very beginning. The Meeting SDK macOS 5-Minute Preflight Runbook, part of the partner-built Zoom plugin in the anthropics/knowledge-work-plugins repository, gives this lifecycle order:

1. Initialize the SDK and register event handlers.
2. Authenticate the SDK session/token.
3. Join or start the meeting or webinar with role-appropriate credentials.
4. Handle in-meeting events and network/media state updates.

Registration belongs to step 1, alongside initialization, and joining is step 3, after authentication. By the time in-meeting events arrive in step 4, the handlers are already in place.